Wonder is a plugin in the Claude marketplace for creating and editing designs with Claude. The work takes place on a canvas where, in the words of Wonder's listing, "every design is real code." Claude has two-way access to that canvas: it can read what is already there, and it can write to it. The plugin's marketplace page is at claude.com/marketplace/plugins/wonder.